**Q: Someone changed the amount on a workspace's API spend limit. Event name?**

It is `workspace_spend_limit_updated`, in the Compliance API activity feed at `GET /v1/compliance/activities`. The activity records that the amount of a workspace-level API spend limit was changed.

You can compare the old and new amounts from the record. `previous_limit_usd` is the threshold before the change and `limit_usd` is the threshold after it, and both are in USD cents, so `10000` means $100. The activity may also include `limit_action`, `request_source`, `tagged_spend_limit_id` and `workspace_id`. Each of these fields is optional and nullable. A change to a per-member Claude Code limit appears instead as `workspace_member_spend_limit_updated`.